**Briefing for a Security Lead: Claude in the Back Office**

This briefing summarizes what Anthropic's guide "The AI investment firm" says about security and controls in its chapter on engineering, data, and security.

**Controls on Claude Code.** The guide describes developers and quants running Claude Code under the firm's controls. It names per-user attribution, sandboxing, and a shared library of approved skills. The group of users is growing beyond technical staff, because analysts, operators, and support staff are starting to use Claude Code as well.

**Limits on system access.** Data teams link Claude to the firm's systems using the Model Context Protocol, abbreviated MCP. An agent receives only the access that its task requires. When the firm builds a new system, the design goal is that an agent can work with it as easily as a person can.

**Security work done with Claude.** The security function is also a user. Security teams work with Claude in red-team, blue-team, and purple-team exercises, which are respectively attacking, defending, and combined exercises. For the security operations team, agents enrich alerts and triage them.

**Stated outcome.** The guide closes the chapter with three results. Engineering teams build more. Junior engineers start from the house standard. The third result applies directly to a security lead: in the guide's words, "The security team can inspect the controls around Claude."